**A Smart Report missing from the default report list**

Archiving removes a Smart Report (Claude's aggregate analysis of organization usage) from view in the organization's default report list. Either an organization admin or the delegate who ran the report does this; a delegate is a member permitted to run reports on a limited scope. The Compliance API's activity feed, `GET /v1/compliance/activities`, logs the action as `claude_insights_report_archived`. Permanent deletion of an archived report is a separate type, `claude_insights_report_deleted`.